Volunteers at a food bank learn from a group chat whether the dawn agent job that matches donations to pantries went through. Behind the chat bot is a loop that fetches the job's history every five minutes.

Webhooks in Claude Managed Agents (beta header `managed-agents-2026-04-01`) make that loop unnecessary. The job is a scheduled deployment, and two event families describe it. `deployment_run.*` events report that a scheduled run started, succeeded or failed. `deployment.*` events report that the deployment was created, updated, paused, unpaused, archived or deleted.

A `deployment_run.*` event carries the run ID as `data.deployment_run_id`, which the bot can look up with the Python SDK:

```python
run = client.beta.deployment_runs.retrieve(run_id)
```

The record holds a `session_id` on success or an `error` on failure. One gap remains: a run started by hand with `client.beta.deployments.run(id)` sends no `deployment_run.*` event, so the chat stays quiet about it.